Credentials are only part of what an admin sets up for Claude in a team workspace. The admin also decides which repos are readable and writable (repository access), which tools and API keys are available (connectors), which folders of instructions, scripts and resources can be loaded dynamically for specialized work (skills and plugins), and what custom instructions and context each channel carries (standing instructions). All four settings belong to the agent identity model of Anthropic's Claude Tag.